**Printable command card: compromised Claude Enterprise MCP tunnel, plain Helm install named `mcp-tunnel`**

This card is for the engineer who runs the tunnel stack.

**Part A, right away, 1 minute at most: save the logs.**

```bash
for p in false true; do
  (umask 077; kubectl logs -n mcp-tunnel -l app.kubernetes.io/instance=mcp-tunnel --previous=$p \
    --all-containers --prefix --timestamps --tail=-1 --ignore-errors --request-timeout=20s >> ~/tunnel-logs.txt)
done
```

The loop covers both settings of `--previous`. A further install writes to a file name of its own. The output can hold sensitive data and belongs on a safe system, but the copy must not hold up Part B and can be made afterward.

**Gate: has the Owner archived the tunnel?** If not, wait. Taking your stack down first could leave an attacker's tunnel client as the sole connection. Once the Owner confirms, proceed without delay, even though open calls will be cut.

**Part B: stop the stack.**

```bash
kubectl delete deployment,replicaset -n mcp-tunnel -l app.kubernetes.io/instance=mcp-tunnel --cascade=orphan
kubectl delete pod -n mcp-tunnel --grace-period=1 \
  -l app.kubernetes.io/instance=mcp-tunnel,app.kubernetes.io/component=gateway
helm uninstall mcp-tunnel -n mcp-tunnel
kubectl -n mcp-tunnel get pods
```

With Argo CD, turn off automated sync before these lines. With Argo CD or `kubectl apply`, drop the `helm uninstall` line.

**Part C: verify.** Repeat Part B if the final listing shows a tunnel pod. The permitted leftovers are `mcp-tunnel-setup` pods from a failed setup Job, which can stay until the stored credentials are deleted, and, on Argo CD only, finished pods of the `mcp-tunnel-cert-renew` CronJob.

**Part D.** Copy any log file that has not been copied yet.